An approver has an agent's request for access to one more host and wants a formal check that it stays within the agreed limit. The checker declines to rule on it at all.

The openshell-policy project in anthropics/claude-quickstarts hit this on NVIDIA OpenShell 0.1.2. It called `GetDraftPolicy` for a sandbox with a pending proposal, converted the `candidate_effective_policy` to YAML, and ran `openshell-prover check` against a boundary, the file stating the most network access a kind of agent may hold. Every endpoint in the gateway's policies, including the proposal's rule, carried both `port: 443` and `ports: [443]`. The prover answered `unsupported`:

```
candidate policy rule '<name>' has no unambiguous host and port
```

As a result, every proposal was unprovable in the form the gateway produced.